# An on-call exchange during a self-hosted Claude Managed Agents upgrade

Two operators are upgrading self-hosted Claude Managed Agents on Kubernetes. Their deployment autoscales its servers, runs a custom sandbox image, and uses the Files API to copy files in and out of sandboxes.

**Mara:** I stopped the servers for the upgrade and ran our usual `helm upgrade` for the server. There are still zero replicas.

**Dev:** That's expected with autoscaled servers that were stopped, whether for an upgrade, a rollback or a restore. The command has to run twice in a row. For the first run, append these options:

```bash
--set server.autoscaling.enabled=false --set server.replicas=2
```

**Mara:** That attempt failed. Should I go back to the plain command?

**Dev:** No, retry with the options still there. Drop them only after the servers are ready. That second run turns autoscaling on again, and you'll briefly see a single server.

**Mara:** The servers are up now, but sandbox pods won't start.

**Dev:** Did anyone build and push `cma-filesync` from the new archive? We copy files in and out of sandboxes with the Files API, so that's needed at each upgrade. Sandbox pods can't start without the image.

**Mara:** Nobody did. I'll build it. Can our own sandbox image stay as it is?

**Dev:** It needs attention every time too. Compare our Dockerfile with `kubernetes/sandbox/Dockerfile` in the new archive, then rebuild and push. Sessions on an outdated image can be missing features, or they can fail to start.